`defaultModelEffort` is a top-level key in the Claude Desktop on third-party (3P) configuration that sets the starting effort level of the default model, the first entry in `inferenceModels`.

```json
{
  "inferenceModels": [
    { "name": "claude-sonnet-5", "maxEffort": "high" },
    { "name": "claude-opus-5", "maxEffort": "high" }
  ],
  "defaultModelEffort": "medium",
  "alwaysStartWithDefaultModel": true
}
```

Under these settings, a user who starts a new task sees Claude Sonnet 5 selected at medium effort.